A 97% gain in the speed of resolving security threats is the result reported in one customer story that Anthropic highlights on its cybersecurity solutions page at claude.com/solutions/cybersecurity. The claim concerns a single customer and credits the improvement to the use of Claude. That customer is Cogent, which, according to the story, resolves security threats 97% faster with Claude.